A paralegal at a small software firm was asked to check where the behavior rules of an open-source project came from before her colleagues started contributing. The project was Claude Code Action, Anthropic's GitHub action that answers questions and implements code changes on pull requests and issues, kept in the repository anthropics/claude-code-action.

The Attribution part of its CODE_OF_CONDUCT.md file settled her question. The Code of Conduct is adapted from the Contributor Covenant, version 2.0, available at https://www.contributor-covenant.org/version/2/0/code_of_conduct.html. Its Community Impact Guidelines, the rules leaders follow when deciding consequences for violations, were inspired by Mozilla's code of conduct enforcement ladder at https://github.com/mozilla/diversity. For common questions, the file points to https://www.contributor-covenant.org/faq, and for translations, to https://www.contributor-covenant.org/translations.